Authorship distinguishes the two kinds of Agent Skills, the reusable instruction packages that Claude applies when a task calls for them. If the work involves a Word, PDF, Excel or PowerPoint file, Anthropic has already written a package for it, called a pre-built Agent Skill. If you author the package yourself and upload it to your Claude Platform workspace, it is a Custom Skill.